A certificate option change on an MCP tunnel in Claude Enterprise involves two installs, meaning two deployments of the tunnel stack: the first one that is being replaced and a second one with the new option. Each of them counts toward the tunnel limits. As long as both are connected, any request can go to either install, so the second install may be serving traffic before the first is removed.